Running the same tool call twice is a risk when a client reconnects to a Claude Managed Agents session and reads past events. Two checks prevent it: whether a result already exists for the call, and whether the client's own record marks the call as started. A call that matches either check is not started again, and the remaining calls get answered. Apply this rule to the calls found in the session's event history fetch.